# Signing in to Claude for Microsoft 365 in Claude for Government

An agency user meets Claude for Microsoft 365 through the Office ribbon. The product is an add-in for Excel, Word, and PowerPoint, offered in early access in Claude for Government. When the administrator's deployment has reached the user, each of the three applications carries a **Claude** button on its **Home** tab, and Office's add-ins window shows the add-in in the **Admin Managed** list. The button opens the Claude pane, a panel beside the open file, and the pane presents **Log in**.

Sign-in takes place in the default web browser rather than inside the pane, and a short code that appears in both places is checked along the way. Selecting **Log in** displays the code in the pane and launches the Claude for Government sign-in page. If the browser stays closed, **Continue in browser** is available below the code. The user has 10 minutes before the code expires, at which point the pane offers **Start over**.

Four actions happen in the browser, in order. The user types their agency email address and then authenticates with the agency's identity provider. Next comes the U.S. Government system-use notification, which the user acknowledges. Last, the user compares the code in the browser with the code in the pane, and selects **Approve** after seeing that they match.

Back in Office, the pane reads **You're signed in**, and **Continue** opens Claude. The first sign-in has one addition: a short welcome and a notice to acknowledge come before the chat box.